How does the new certificate option get onto an MCP tunnel in Claude Enterprise? It arrives with a second install, added as another install of the existing tunnel. You bring two decisions to it: the new option and, on Helm, any replica count picked to keep all installs at three tunnel clients or fewer. With those in hand, complete the Helm setup or the Docker Compose setup from its first step through its last.